`POST /v1/organizations/spend_limit_increase_requests/{id}/deny` denies a member's pending request for a higher spend limit. It is part of the Spend Limits API, available to Claude Enterprise organizations only, and requires an Enterprise Admin API key with the `write:spend_limits` scope. Anthropic emails the member about the denial by default, and `suppress_notification` suppresses that message. The Python SDK beta call:

```python
client = anthropic.Anthropic()

increase_request = client.beta.organization.spend_limits.increase_requests.deny(
    "slir_01AbCdEfGhIjKlMnOpQrSt", suppress_notification=True
)

print(f"id: {increase_request.id}")
print(f"status: {increase_request.status}")
```